Marisol coordinates travel for a small touring dance company, and she already plans the itinerary in conversations with Claude. Each time a new stop is confirmed, she has to leave the chat, open a travel site in another tab and hunt for a cheap place to stay. She would like the hotel search to happen where the planning happens.

The Super.com listing in the Claude marketplace addresses this. It sits at claude.com/marketplace/plugins/super-com under the tagline "Compare hotels and find the lowest rate," and it lets users find hotel deals on Super.com from inside Claude. Marisol opens that page and uses its "Add to Claude" link, which opens in a new tab. From then on she can look for Super.com hotel deals in the same place where she works out the tour.